A team that reaches Claude through the `AnthropicBedrock` client gets no exemption from the Text Completions removal in the `anthropic` Python SDK 1.x; the interface is gone there as well. An inventory of affected code should cover more than the request method. Look for type annotations on completion results and for the turn markers embedded in prompt strings. By name, the removed items are `client.completions.create()`, the `Completion` types, `anthropic.HUMAN_PROMPT` and `anthropic.AI_PROMPT`. The replacement call is `client.messages.create()`.